# Briefing: Snowflake's Use of Claude

**Subject.** Snowflake is a large software company in North America that uses the Claude Platform. Anthropic's customer case study, titled "Snowflake powers enterprise data intelligence with Claude," describes how Snowflake lets enterprises use Claude to gain improved insights from structured and unstructured data alike, with rigorous security standards maintained.

**Reported results.** The case study lists three outcomes that Snowflake achieves with Claude.

1. Accuracy is greater than 90% on complex text-to-SQL tasks, meaning the conversion of natural language requests into SQL database queries. The figure rests on internal benchmarks.
2. Delivery of data in natural language is enhanced for more than 10,000 global enterprises.
3. Time-to-insight is accelerated, with Claude running on Snowflake's governed customer data.

**Leadership view.** Christian Kleinerman, Snowflake's EVP of Product, described the partnership with Anthropic as "a massive leap forward" in expanding on Snowflake's promise of easy, efficient and trusted AI. In his account, Anthropic's models come to customers' enterprise data "where it already lives, within the security and governance boundaries of the AI Data Cloud."

**Direction.** Harshal Pimpalkhute, Principal Product Manager for Cortex AI, Snowflake's platform through which customers interact with their data, pointed to what the two companies each contribute. Claude supplies reasoning, planning and problem-solving, he said, and Snowflake supplies a platform that over 10,000 organizations worldwide trust. His claim was that the combination lets enterprises unlock their data's potential with Cortex Agents and large-scale data processing.